A cloud engineer has been asked to stand up the sample app from a conference demo and needs the commands in order. In Anthropic's archived riv2025-long-horizon-coding-agent-demo repository, the demo app is called Canopy, and CLAUDE.md lists its deployment steps. Infrastructure comes first, then the Docker image goes to ECR, whose URI `make show-config` prints:

```bash
make deploy-infra
make show-config
aws ecr get-login-password --region us-east-1 | docker login --username AWS --password-stdin <ECR_URI>
docker build --platform linux/arm64 -t <ECR_URI>:latest .
docker push <ECR_URI>:latest
make update-runtime-env
make get-runtime
make reset
```

She repeats `make get-runtime` until the output shows `"status": "READY"`, and only then runs `make reset` to reset state. The repository's README warns that the code is unmaintained and provided as-is, and advises reviewing its IAM policies, command allowlist and test-verification gates before deploying to an account with real workloads or data.